An app on the Zoom Video SDK for Web that has to follow the state of a live stream gets a `LiveStreamStatus` value each time that status changes. The value is passed directly as the handler's argument, with no surrounding object of named fields. The event to subscribe to with `client.on`, per the events reference in the Zoom plugin for Claude, is `live-stream-status`.

```typescript
client.on('live-stream-status', (status: LiveStreamStatus) => { /* handle */ });
```